**Q: I've administered Claude for my company for a while, and I remember tags being something you could only put on projects. Am I remembering that right?**

You are. Until Anthropic announced the beta of tags on chats and sessions on December 11, 2026, projects were the only thing in Claude that could take a tag. The beta extended tagging to three more kinds of work for Claude Enterprise users: chats, Claude Code sessions, and Cowork tasks. Each of these can be given a cost code, such as CC-1042, and admins can then view the spend for that work by tag. The extension is limited to eligible Claude Enterprise organizations.